Order matters when you copy GitHub IDs into Terraform for a Claude API federation rule. Run `gh api repos/example-org/research-agents --jq '.id, .owner.id'`, swapping in the full name of your own repository, and it prints the repository's numeric ID, then its owner's. In the Anthropic Terraform provider's team CI identity example, the first belongs in `github_repository_id` and the second in `github_repository_owner_id`. Each variable must be declared, and each holds its number as a string.